# Exercise: updating a shared rules file through Amazon Bedrock InvokeModel

**Problem.** A conversation with Claude runs through Amazon Bedrock's InvokeModel API with `adaptive` thinking. Its `system` field includes a rules file that others can edit, and `system` already changed once at turn 8. A file-reading tool is declared. The file holds no secret, injected text or personal data that must be deleted. It has just changed again, and the team wants to keep recent thinking and see which blocks get dropped. What should the next request contain?

**Solution.**

*History.* Claude's `thinking` blocks are checked against the content before them, so `system` and the opening message go out exactly as last sent. The new file version is appended as a `tool_use` / `tool_result` pair. Thinking produced since turn 8 is kept.

*Setting.* Because `system` changed earlier, the request also sets `thinking.block_binding.prefix_mismatch_behavior` to `"drop_block"`, which requires `adaptive` thinking.

*Beta.* Drops are reported in `input_transformations`, which depends on `thinking-binding-controls-2026-08-01`. InvokeModel takes beta names from the body, one per array element, and not from a header:

```json
"anthropic_beta": ["thinking-binding-controls-2026-08-01"]
```

The Claude API, Claude Platform on AWS, Microsoft Foundry, Google Cloud and the `bedrock-mantle` endpoints of Claude in Amazon Bedrock would take the identical name in the `anthropic-beta` header. Check acceptance first, since some platforms do not accept every beta.

**Remaining cost.** The old rules stay in `system`, where Claude reads them as an instruction. If they had contained a secret, injected text or personal data that must be deleted, leaving them would be ruled out and the text would have to be removed.